**Q: I assumed the supporting contract quotes in the tabular-review skill's Google Sheet get attached as comments on each cell. Is that how it works?**

No, they go in cell notes. The Google Sheets output spec for the corporate-legal plugin's tabular-review skill, in Anthropic's claude-for-legal repository, distinguishes the two: notes are persistent annotations, while comments are collaboration threads. Notes surface when you hover over a cell, and they do export to `.xlsx` as comments.

One limitation matters for meetings. Notes are per-cell and invisible in print. If the output will be printed or turned into a PDF, for a partner meeting for example, the spec tells Claude to also write the quotes into the `Flags` sheet so that they survive.